**Questions and answers about linked billing on the Claude Platform**

*What gets linked?*
A customer links its Claude Platform organization to a third-party platform, and Claude API usage is billed directly to that organization. The feature, from Anthropic, is in beta.

*Does the platform receive the customer's API key?*
It does not. No API key changes hands, so the customer's keys stay inside its organization, and the platform has none of them to store, encrypt or rotate.

*How does the customer pay?*
After linking through Anthropic's hosted flow, the customer can either pay as it goes or draw down from an existing Anthropic commitment.

*Do the customer's organization settings carry over?*
Settings such as IP allowlists, encryption keys and data retention in the customer's organization don't apply, because requests run in the platform's organization.

*Which platforms supported it at launch?*
As of November 17, 2026, supporting platforms included Asana, ClickHouse, Factory, Gumloop, Harness, Higgsfield AI, Kilo Code, Linear, Major, Mintlify, Omni, OpenArt, Niteshift, Railway, Ramp, Runlayer, Tessera, Tines and Warp.

*Where can a customer find a platform and link to it?*
Platforms that offer linked billing can be found on Claude Marketplace, and a Claude Platform customer can link its organization from any supported platform.

*How does a platform add support?*
A third-party platform creates an app in Console and follows the steps in the docs.